**Q: I heard Juno, the chronic illness assistant, was built by just two people. Is that actually true?**

Yes. According to Anthropic's customer case study on Juno, the app was built and maintained by a two-person team using Claude Code, Anthropic's agentic coding tool. The product took shape during Y Combinator's Spring 2026 batch, when those two people had to ship fast. At the time of the case study, Juno had onboarded more than 100,000 patients since launching in October, with the app still in the hands of that same two-person team.